**Q: I've got three vendor quotes as PDFs and have to pick one. Is this something Claude can help with, or does it only summarize one document at a time?**

Claude can compare the whole set. Upload all the proposals into one chat and tell Claude what matters for your decision, for example monthly cost, contract length or support. Claude reads each proposal completely, extracts the pricing and the terms, and identifies the differences that bear on your choice. It then creates a comparison spreadsheet that shows the vendors side by side, so that you have one structured view of the offers. Stating your decision criteria is the important step on your side, because Claude extracts the details that you need for that decision.